When every new event fails its inclusion proof against Anthropic's Access Transparency transparency log (beta), check first whether your verifier release can rebuild the log's newest leaf version, meaning its newest entry format. If that is not the cause, or the failure is of another kind, you have a security finding and not a transient error. Preserve the output and state file, then contact Anthropic support or your account representative. `axt-verify` signals such failures with exit status `1`. It exits `0` when nothing failed, even if the report lists not-logged events or, in `run`, pending ones.